**A 45-second window to approve a widget's call**

Forty-five seconds is how long a user has to approve a tool call from the widget of a local MCP server they added, after which Claude Desktop on 3P rejects the call. The question appears for every call, and it exists from version 20.3155.0 onward. On an older version, the same call from the widget, which is called an MCP App, is rejected and the user is never asked. Both behaviors apply to tools that the organization's settings mark as `ask`.